Matching a prompting question to the right Sonnet guide depends on the version. Computer use, unrequested changes, reducing thinking, research and long agent tasks, progress updates and reports, system prompt rules and formatting instructions belong to "Prompting Claude Sonnet 5.6." Complex visual inputs, tool-call handling, tool use in chat, JSON output on reasoning tasks, running without up-front thinking, and initiative and scope are differences from Sonnet 5 in "Prompting Claude Sonnet 5.5." Changes from Sonnet 4.6 in design and frontend defaults, literal instruction following, tool use triggering and response length are in Anthropic's "Prompting Claude Sonnet 5."